`ANTHROPIC_FEDERATION_RULE_ID` and its companion environment variables configure workload identity federation for Admin API access from CI. They name the `org:admin` federation rule, the organization UUID, optionally the rule's target service account, and the identity JWT, supplied as a file path or through `ANTHROPIC_IDENTITY_TOKEN`. An Anthropic SDK client constructed with no arguments, or the `ant` CLI, then exchanges the token automatically and refreshes before expiry.

```bash
export ANTHROPIC_FEDERATION_RULE_ID=fdrl_...
export ANTHROPIC_ORGANIZATION_ID=<org-uuid>
export ANTHROPIC_SERVICE_ACCOUNT_ID=svac_...       # optional
export ANTHROPIC_IDENTITY_TOKEN_FILE=/path/to/jwt
```